A publisher's tooling team uploads a copy-editing plugin, then notices that its title stops mid-word and its long blurb loses the final sentences. The upload reported no error, and both texts came from the skill file at the plugin's root.

This trimming is how the Plugins API for Claude Enterprise organizations treats a top-level `SKILL.md` that adds to the manifest. That happens when the file's frontmatter declares plugin components under a manifest key such as `commands` or `mcpServers`. The frontmatter's `name` then becomes the manifest's `displayName`, cut to its first 64 characters. A `description` that the manifest takes from that file is cut to its first 500 characters.

The team can shorten the frontmatter text to fit those lengths. It can also set `displayName` (at most 64 characters) and `description` (at most 500) in `.claude-plugin/plugin.json`, since the manifest wins wherever both set a value.